A developer at a small accounting software firm built an integration that lets Claude work with the firm's product, and it has been listed publicly for a while. Her manager keeps asking whether anyone uses it and whether it runs well, and she wants one place to check.

Anthropic announced such a place in the Claude changelog on June 8, 2026. Anyone who publishes a connector in the Claude connector directory gets a dashboard showing how that connector performs across Claude products. It covers adoption, errors and latency, which is how long the connector takes to respond. The dashboard was announced as a public beta. Because her connector is published in the directory, it qualifies, and she can view the figures on the Submissions page if she has Admin or Owner access on a Team or Enterprise plan.